A journalist covering the aid sector assumes that a charity picks an AI tool by how many hours it saves, and she asks what one organization actually looked at first. At Prosper Global, which was choosing a model for triage in its community feedback mechanism, CARM, the work could touch safeguarding. Nayid Orozco, its AI Solutions and Delivery Manager, recalled that the first questions "were not about speed." He said, "They were about data, responsibility and control." Prosper Global needed a provider that would not train on its data, that held inputs for as short a window as possible, and that could show real certifications rather than promises. Orozco said Anthropic's commercial terms, together with ISO 27001, ISO 42001, and SOC 2 certifications, "are what let us even start the conversation."